Two Claude configurations (model, effort and thinking combinations) sometimes come out too close in seconds for the chosen timing test to tell apart. The one with higher quality on the eval wins. Should quality not decide it, the cheaper one is chosen, and after that the one that changes less from the current baseline setup. A measured latency search calls such configurations tied, and this ordering is its rule for how a tie is settled, written before any comparison is run.